Reference docs placed in the Claude Cowork working folder, the folder Cowork reads from and writes to, shape a sales pipeline review in two ways. The stage exit criteria cause stage hygiene to be scored against the team's own definitions. Last week's review doc leads the new document to follow the format the manager already expects.